Remote Control is a Claude Code feature that keeps a session running on your own machine while you steer it from a phone or browser. Choose it for a long task that is already in progress locally, or that needs something only your machine has. It works only while the computer stays on and the `claude` process keeps running. To continue an existing terminal session from another device, run this in it:

```
/remote-control
```

Remote Control is available on Pro, Max, Ultra, Team, and Enterprise plans, and API keys aren't supported. On Team and Enterprise, an Owner must first enable the Remote Control toggle in Claude Code admin settings.